**`/claude-security:attack-surface-analysis`**

This command starts the attack surface analysis in the Claude Security plugin for Claude Code:

```
/claude-security:attack-surface-analysis
```

A request in plain words, such as "run an attack surface analysis of this repository", starts it as well. Claude Code has to be opened at the root of the repository. The analysis covers the whole checkout, and it refuses to start when Claude Code is opened in a subfolder.